**Q: Who actually moves the mouse when Claude automates a desktop? I pictured Anthropic's servers doing it remotely.**

Your application does. On Claude Platform, desktop automation goes through the computer use tool, which Anthropic defines as a client toolset: a group of tools whose calls are executed on your side. Claude decides autonomously when to take a screenshot, where to click and what to type, and it expresses each decision as a tool call in the API response. Anthropic doesn't perform the action. Your code runs the call in an environment that you control, returns one `tool_result` block for each `tool_use` block, and calls the API again. The current version of the toolset is `computer_toolset_20260801`.